**Q: I operate an authorization server in front of several MCP servers and have opinions on how clients get registered. Is that a topic anywhere?**

It is. Client identity and registration is in scope for the Authorization Interest Group of the Model Context Protocol (MCP), and what the group wants on this topic is operator experience like yours. Four approaches are named: Dynamic Client Registration (RFC 7591), Client ID Metadata Documents, software statements, and pre-registered clients. If you have run any of them with MCP clients, you can describe how it went in the `#auth-ig` channel on the MCP Contributors Discord. Joining needs no formal membership or approval.